**Q: In JSON my MCP list tool has a `next_offset` field, fine. But when it replies in Markdown, how is the model supposed to know there's more to fetch?**

Tell it in the last line of the text. For paginated output in Markdown mode, the mcp-builder skill's guide to v2 of the MCP TypeScript SDK (anthropics/skills repository) advises finishing the text with instructions for getting more results. Its example wording is:

```
More results: call again with offset=20.
```

The line names the tool's `offset` argument and gives the value to pass. In the guide's pattern, Markdown mode returns only the Markdown text, without `structuredContent`, so the text is where this information has to go.